The platform team replaced a logging tool, and Amara worries that the on-call playbooks still point at the old one.

Anthropic's On-Call Kit addresses this with the Drift check, a required weekly part of the handoff Claude writes under the `handoff` skill. Claude is told to flag any `STACK.md` binding (a capability mapped to a connected tool) that failed or returned a 403 during the week's work. It also flags any reference file whose first-checks cite a tool or query that no longer responds, and signs in the `deploys` feed or announcement channels that infrastructure changed under the playbooks: a migration completed, a tool replaced, a service renamed.

The check further compares the "Standing work" canvas, the routine registry, with the channel's actual routines. Claude fixes the registry and flags any routine that exists but was never registered.